To stay independent of screen sizes, a QA developer asks Claude to locate buttons in app screenshots as fractions of the width and height, such as 0.62 across and 0.31 down. It looks tidy, but it is the wrong format to request.

Claude works best with absolute pixel coordinates. Anthropic's vision coordinates guide recommends asking for pixel coordinates explicitly and recommends against normalized (0–1) coordinates. His prompt should say something like: "Give the position of the Save button in pixel coordinates." The Claude Cookbook zoom tool, which runs on claude-fable-5, follows the same rule and takes pixel values (x1, y1)–(x2, y2).

There is one catch. The pixels refer to the image Claude saw, after any automatic downscaling. He should resize each screenshot before uploading, so the image he holds is exactly the one Claude sees.